The `session.status_idle` branch of the basic Claude Managed Agents (beta) loop for following dynamic workflow runs has one exit: stop reason `end_turn` with no run open. Every other idle falls through and the loop goes on reading the stream. That includes `budget_reached` (the session is paused at its budget) and `retries_exhausted` (the agent gave up on an error), which your own code has to handle. The Python branch, with `open_runs` as the set of unended run IDs:

```python
for event in stream:
    match event.type:
        case "session.status_idle":
            if not open_runs and event.stop_reason.type == "end_turn":
                break
            # Any other idle: still waiting. Handle budget_reached and retries_exhausted here.
```